**Before I add it to a project, let me check: MacOS-MCP is MIT-licensed and written as a Python package, correct?**

Yes, on both counts. The Claude marketplace listing for MacOS-MCP states that it carries the MIT license and describes it as a focused Python package with minimal setup. These points appear together under the key feature "Lightweight and Open Source." The package is an MCP server that bridges AI agents with the macOS operating system. Minimal setup still comes with some prerequisites: the listing requires Python 3.11 or higher and the UV package manager, which runs the package in a managed Python environment, along with macOS 12 or higher and Accessibility permissions.